**How do I change someone's role in my Anthropic organization from a script instead of clicking around?**

Use the Update User endpoint, which is part of the beta organization endpoints of the Claude API. Its job is to update the organization role of one member. You send a `POST` request to `/v1/organizations/users/{user_id}` on `https://api.anthropic.com`, putting the member's ID where `{user_id}` appears and the new role in the JSON body under `role`. The full URL therefore has the form `https://api.anthropic.com/v1/organizations/users/{user_id}`. Keep in mind that the roles you may assign depend on whether yours is a Console or API organization or a Claude Enterprise organization.